Keeping context lean in an agent that runs for a long time is a problem for which Anthropic names three techniques in a Code with Claude session description. Viewers are told that they will learn to do it "with tool search, programmatic tool calling, and compaction." The session that covers this trio is "Getting more out of the Claude Platform", and claude.com lists a recording of it.